A furniture retailer generates product descriptions with the Claude API from two Cloud Run deployments, one live and one for testing. The testing copy will be switched off during a redesign, and the developer wants to remove its access without pausing the live catalog.

Both deployments authenticate through Workload Identity Federation (WIF), which exchanges a Google-signed identity token for a short-lived Claude API access token. A federation rule defines which Google tokens Anthropic accepts. Production and staging should each have their own rule, because one rule can then be revoked while the other environment keeps working.

The developer creates two rules, such as `gcp-catalog-production` and `gcp-catalog-staging`, on the Workload identity page of the Claude Console or through the Admin API. Both can point to the same federation issuer, `https://accounts.google.com`, since one issuer covers every Google Cloud surface. Each deployment passes its own rule ID as `federation_rule_id` in the Python SDK's `WorkloadIdentityCredentials`.